Yuki's customer-service bot has the names of a partner server's actions typed into its configuration, copied from an email. She would rather have the bot ask the server what it can do.

In the Model Context Protocol (MCP), version `2026-07-28`, a client discovers available tools before attempting to use them by sending `tools/list` with the standard `_meta` fields:

```json
{
  "jsonrpc": "2.0",
  "id": 2,
  "method": "tools/list",
  "params": {
    "_meta": {
      "io.modelcontextprotocol/protocolVersion": "2026-07-28",
      "io.modelcontextprotocol/clientInfo": {
        "name": "example-client",
        "version": "1.0.0"
      },
      "io.modelcontextprotocol/clientCapabilities": {
        "elicitation": {}
      }
    }
  }
}
```

An example result holds `"resultType": "complete"` and a `tools` array whose entries each have `name`, `title`, `description` and `inputSchema`. It also carries `"ttlMs": 300000`, a freshness hint that lets the list be cached for five minutes, `"cacheScope": "public"`, which indicates who may reuse it, and `io.modelcontextprotocol/serverInfo` in `_meta`. Yuki's bot uses each `name` as the identifier for executing a tool.